Three faults can sink a public reply to a complaint: sounding defensive, quoting policy at an upset person, and looking like a rebuttal to each future customer who comes across it. All three are charged against a sample reply that opens with "We're sorry you feel this way," then invokes "Our records" about the technician's arrival and a policy that parts orders "can take 5-7 business days." That sample is the bad negative-review example in the review-reputation skill of Anthropic's Small Business plugin.